**Q: A colleague told me that wrapping each API endpoint as its own MCP tool isn't enough for a good design. Is she right?**

She is, by the strategic design checklist in the Node/TypeScript MCP guide of Anthropic's mcp-builder skill (anthropics/skills), a guide for projects already on v1 of the TypeScript SDK. Its first item reads "Tools enable complete workflows, not just API endpoint wrappers". Four more items follow. Tool names should reflect natural task subdivisions. Response formats should optimize for agent context efficiency. Human-readable identifiers should be used where appropriate. Error messages should guide agents toward correct usage. The guide asks you to confirm these points before finalizing the server.